**`VectorStoreIndex` and `SummaryIndex` per document**

`VectorStoreIndex` and `SummaryIndex` are the two LlamaIndex indexes that the Claude Cookbook recipe "Multi-document agents" (Python, published March 2, 2024) builds for every document. Both are created with `from_documents(...)` and converted into query engines with `.as_query_engine()`. In the loop below, `city_docs` maps each title to its loaded document:

```python
from llama_index.core import SummaryIndex, VectorStoreIndex

for wiki_title in wiki_titles:
    vector_index = VectorStoreIndex.from_documents(city_docs[wiki_title])
    summary_index = SummaryIndex.from_documents(city_docs[wiki_title])
    vector_query_engine = vector_index.as_query_engine()
    summary_query_engine = summary_index.as_query_engine()
```